**Protecting `requestState` in an MCP upload**

`requestState`, the string a remote MCP server gives Claude with an upload request and receives back on the second call, can be protected in two ways. The server can keep the contents in storage that all its instances share and use a random ID that looks them up as the value. It can instead put the contents in the string, sealed with authenticated encryption and a key that every instance holds. Both options apply to the experimental File Uploads and Downloads extension (`io.modelcontextprotocol/files`).